**Q: What's actually inside the thing Claude sends when it wants a tool run, and which part do I need to hang on to?**

The Claude API returns a `tool_use` content block with three pieces: the name of the tool, a unique `id`, and the structured `input` holding the arguments. Your own code runs the tool using the name and input. Keep the `id`, because your reply is a `tool_result` block whose `tool_use_id` has to match it.

In the Python SDK, where `response` is the Messages API response and `result` is your tool's output:

```python
tool_use = next(block for block in response.content if block.type == "tool_use")
print(tool_use.name, tool_use.input)

result_block = {
    "type": "tool_result",
    "tool_use_id": tool_use.id,
    "content": json.dumps(result),
}
```